**`cloud` as the usual environment type**

`cloud` is the Claude Managed Agents environment type in which Anthropic provisions a sandboxed container per session for the agent's tools. It is the right choice for most simple jobs. The alternative, `self_hosted`, has the tools execute on the developer's own worker, and three signals call for it: tools that must run on the developer's infrastructure, secrets that can't leave that infrastructure, and binaries or data that the cloud container won't have.